**Two problems hidden in one product line**

A 20x25 filter selling 4.1 per day with 38 on hand appears healthy. Split by variant, the 1-inch version is running out in four days while the 4-inch version has nine months of stock. The combined figure conceals both the coming stockout and the pile-up. This illustrative case explains why the inventory-planner skill in Anthropic's small-business plugin directs Claude to calculate sales rates per variant instead of per product.